Olu maintains a game engine with one huge generated source file. Whenever Claude Code works on it, the session stops with `Autocompact is thrashing: the context refilled to the limit...`. The error means that automatic compaction worked but the context refilled to the limit right away, several times running.

He has several ways to recover. First, he can ask Claude to read the oversized file in smaller chunks, such as a line range or a single function. Second, he can run `/compact` with a focus that drops the large output:

```
/compact keep only the plan and the diff
```

Third, he can move the large-file work to a subagent, which runs in a separate context window. If the earlier conversation is no longer needed at all, Olu can run `/clear`.